**Starting simple: Anthropic's prompting tip**

"Best practices for prompt engineering for 2026," Anthropic's guide dated November 10, 2025, gives this pro tip: "Start simple and add complexity only when needed." It adds that each addition should be tested to see if it actually improves results. The guide supports this with two warnings: longer, more complex prompts are not always better, and the first prompt rarely works perfectly, so it needs testing and refinement.